**Worked example: applying "spread vs cluster" from the math-olympiad skill**

The math-olympiad skill, part of the math-olympiad plugin in the GitHub repository anthropics/claude-plugins-official, describes a pattern called spread vs cluster in its reference file `known_constructions.md`. The steps below follow that pattern with n = 16, so √n = 4.

1. **Check the problem's shape.** The pattern applies when a problem asks to maximize the size of something, such as tiles, intervals or independent sets, under a one-per-row/one-per-column constraint. Here, 16 forbidden positions are placed with one in each row and one in each column.

2. **Distrust the diagonal.** According to the file, symmetric choices such as the identity, the diagonal or regular spacing are often the worst case in optimization over permutations or configurations, because symmetry can prevent the large substructures that the objective rewards. A symmetric placement turns the forbidden region into a contiguous band and leaves only thin slivers, whereas spread-out forbidden positions leave fat windows.

3. **Spread by residue.** Partition into √n groups, here 4. Assign each group to a residue class mod √n, here one of the remainders 0, 1, 2 and 3 on division by 4. Within each group, place in reverse order. The file says that any contiguous block of √n rows or columns, here 4, then has its forbidden positions spread across all residue classes.

4. **Compare with small cases.** A separate pattern in the file says that if brute force over n = 2..8 yields a sequence matching `an + b√n + c` better than `an + b`, the optimum has √n-sized blocks. It advises seeking a construction parameterized by k where k = √n balances two competing costs, for example k things of size n/k. At n = 16 and k = 4, that is 4 things of size 4.